**New to Claude here. Where do I go to install a plugin?**

Everything starts in Customize, which gathers your plugins, skills, and connectors in one place.

1. Open Customize in the left sidebar, or go to claude.ai/customize on the web.
2. Open the Plugins tab.
3. Open the Discover tab to see what's available.
4. Select the plugin and click "Add."

If your message box shows "Chat" and "Cowork" options and you want Claude Cowork, open the "Cowork" tab first and then Customize. In the new Claude experience, open Customize directly. You can also upload a custom plugin file that you built yourself. Only install plugins from sources you trust, and on Enterprise plans your admin may restrict which ones you can install.